# Design note: how the MCP Tasks and Events Working Group measures success

**Context.** Clients of the Model Context Protocol (MCP) learn about server-side updates today by polling or by holding an SSE connection open. The Tasks and Events Working Group is chartered to specify a standardized callback mechanism, webhooks or similar, and to keep developing Tasks, MCP's existing basis for durable asynchronous execution. Five criteria define success for the group.

**Criteria about Tasks.**

1. Tasks, the `io.modelcontextprotocol/tasks` extension, is fully stabilized on the basis of implementation feedback and is promoted from an extension into the core MCP protocol. Both halves count: a stable Tasks that remains an extension does not meet the criterion.
2. Lifecycle ambiguities and conformance gaps that block the stabilization of Tasks are resolved or explicitly dispositioned. Two outcomes are acceptable for each blocker. It can be fixed, or it can receive an explicit decision about how it is handled.

**Criterion about event delivery.**

3. A SEP, meaning a proposal for the MCP specification, defines the trigger/callback mechanism together with its subscription lifecycle, and that SEP is accepted.

**Criteria about implementation and testing.**

4. Reference implementations exist in at least two Tier-1 SDKs. One SDK alone falls below the threshold.
5. The new primitives have conformance test coverage.

**How the criteria fit together.** The first two deal with something MCP already has as an extension, while the third deals with the mechanism that lets servers push notifications. The last two ask for more than specification text, since they require code in two or more Tier-1 SDKs and conformance tests for the primitives that the group introduces.